A chess coaching site plans a panel that shows students how the model worked toward its suggested move. The prototype calls Claude from the OpenAI SDK with a changed base URL. The developer searches the response for the reasoning and finds none, then sets `reasoning_effort`, and the request succeeds as if the field were absent.

Both results are expected in the OpenAI SDK compatibility layer, Anthropic's route for testing the Claude API with OpenAI client code. Its responses leave out Claude's thinking, and it ignores the OpenAI `reasoning_effort` field. Thinking can still run: it is on by default for Claude 5 and later models and Claude Mythos Preview, and other models take a `thinking` field in the request body.

For the panel, the native Claude API is the fit, because it can return summarized thinking.